Reading her request logs, Mei notices that her coding tutor agent sends the same tool definitions, system prompt and conversation history to the Claude API on every call. The model reprocesses all of it before the student sees a word.

Prompt caching stores content the model has already seen so that later calls don't need to reprocess it. That makes it a lever for cutting time to first token (TTFT), the wait before any response appears. The savings grow with the size of the repeated content and the number of calls that reuse it.

Short tasks may gain little speed. In a Claude Cookbook test published November 2, 2026, on Opus 5.5 at medium effort with prompts of about 17,000 tokens and 3.5 calls per task, p90 (90th percentile) TTFT moved from 0.70 to 0.69 seconds, within noise, while cost per task fell 85%.